**Haiku 5.5 at `low` effort in the Claude Cookbooks latency ranking**

Haiku 5.5 at `low` effort is left out of the final ranking in the Claude Cookbooks latency optimization notebook. It fell short of the notebook's 95% bar on the baseline loop. The final run, recorded in `race.jsonl`, contains 36 settings, and the notebook ranks the other 32 once Haiku 5.5 at `low` is removed.